For a Claude Agent SDK agent to see `CLAUDE.local.md` and `.claude/settings.local.json`, an explicit list of setting sources has to contain `"local"`. The SDK then looks for `settings.local.json` in the working directory's `.claude/` folder, and a working directory inside a git repository can also get it from the repository's root. It looks for `CLAUDE.local.md` in the working directory and the directories above it. Python names the option `setting_sources`, and TypeScript writes it this way:

```typescript
options: { settingSources: ["local"] }
```